Before assigning any outside training, a learning coordinator at a logistics firm has to write down what employees should be able to do afterwards. He is considering an introductory lesson on working with AI and needs its intended outcomes for his form.

The Claude Academy lesson "Why do we need AI Fluency?", part of the course "AI Fluency: Framework & Foundations", states two learning goals that he can record. By the end, a learner should understand what AI Fluency means and why it matters in today's rapidly evolving technological landscape. The learner should also recognize three emerging ways that people collaborate with AI: Automation (the AI completes specific tasks from instructions), Augmentation (person and AI partner on creative thinking and task execution) and Agency (the person configures the AI to work independently on their behalf).